After a move from Opus 4.7 to Mythos 5.1, a Claude API request that used to succeed can start returning a 400, and changing the effort level up or down won't help. The same break occurs between Opus 4.8 or Opus 4.7 and any of Fable 5/5.1/5.2 or Mythos 5/5.1/5.2 when the code switches thinking off explicitly. The offending field is `thinking: {type: "disabled"}`, which those two Opus models allow. On Fable and Mythos, leave the whole `thinking` parameter out.